The entity tabs of the consolidated dataset in the claude-for-manufacturing plugin share eight columns that appear on every row. Five are required: `site`, `source_system`, `source_ref`, `as_of` and `join_status`. Three are nullable, marked "Degrades" in the contract: `mismatch_class`, `contradicted_by` and `integrity_flags`. The `as_of` column is a timestamp with zone, and it records when the originating system recorded the data, not when the plugin read it.